**Q:** What does "re-probe down-left" mean in a Claude cost-reduction search?

**A:** Picture a grid of model tier against effort level, where each combination is a cell. Once you have finished hillclimbing the prompt on a frozen model, you test one cheaper neighbor of the cell that passed: either the same model at one effort notch lower, or one model tier lower at the effort that just passed. The reason is that earlier failures on cheaper cells were measured with the old prompt. Cleanup can make such a cell viable, so those verdicts expire when the prompt changes. Re-check prompt cache health after the switch, as after any model or effort decision.